Anthropic tells one AWS caller from another by the role ARN, formatted `arn:aws:iam::<account>:role/<role-name>`, that STS writes into the token's `sub` claim. It also looks at the audience, so the workload passes `https://api.anthropic.com` when it calls `GetWebIdentityToken`. Both expected values are recorded in the Workload Identity Federation (WIF) resource that matches tokens for the Claude API, the federation rule.